**Our staff use Cowork. Is its activity monitored through the Claude API's OpenTelemetry tracing setup?**

*I figured one guide covered every Claude product.*

Cowork has its own guide. OpenTelemetry tracing for the Claude API and the Anthropic SDK concerns Messages API requests, tool uses, and Managed Agents sessions. Three products have their monitoring documented separately:

- Claude Code: see Claude Code monitoring.
- Agent SDK: see Agent SDK observability.
- Cowork: see Cowork activity monitoring.

For your staff, start with Cowork activity monitoring. Note that the Agent SDK is on this list too: for an Agent SDK application, follow Agent SDK observability instead of the SDK tracing instructions for the Anthropic SDK.